# Calling managed code from native callbacks in C++/CLI

The partner-built Zoom plugin in the GitHub repository anthropics/knowledge-work-plugins includes a UI Integration Guide for Zoom Video SDK Windows. It teaches C++/CLI wrapper patterns for .NET integration, among them Pattern 3 (`gcroot<T^>` for native-to-managed callbacks), Pattern 4 (destructor plus finalizer for IDisposable), Pattern 5 (string conversion) and Pattern 6 (array/buffer conversion). Pattern 3 covers the case where native code has to call back into managed code.

Its central tool is `gcroot<T^>`, brought in with `#include <vcclr.h>`, which gives a native class a reference to a managed object that is safe under garbage collection (GC). The guide marks it as critical: it keeps the .NET garbage collector from moving or collecting the managed object while native code holds the reference, and callbacks will crash without it.

A native handler class implements the SDK's callback interface, forward-declares the managed `ref class`, and stores the wrapper in a `gcroot` member through its constructor:

```cpp
#include <vcclr.h>

namespace MyLibraryWrapper { ref class ManagedWrapper; }

class NativeEventHandler : public INativeEventListener {
private:
    gcroot<MyLibraryWrapper::ManagedWrapper^> m_managed;

public:
    NativeEventHandler(MyLibraryWrapper::ManagedWrapper^ wrapper)
        : m_managed(wrapper) {}

    void onEvent(int eventCode, const wchar_t* message) override {
        MyLibraryWrapper::ManagedWrapper^ wrapper = m_managed;
        if (wrapper) {
            wrapper->FireManagedEvent(eventCode, gcnew String(message));
        }
    }
};
```

The SDK invokes the callback on a background thread. Inside it, the member is copied into a local handle, tested for null, and only then used.

On the managed side, the wrapper publishes ordinary .NET events for C# and places the methods that the handler calls under `internal:`:

```cpp
public ref class ManagedWrapper {
public:
    event EventHandler<EventArgs^>^ SomethingHappened;
    event EventHandler<DataEventArgs^>^ DataReceived;

internal:
    void FireManagedEvent(int code, String^ message);
    void FireDataEvent(array<Byte>^ data);
};
```